**On call, got paged: refreshes for a linked customer failed and our system gave up on them. Is a relink the fix?**

It can be, after two checks. In Linked billing (Claude Platform OAuth, a beta service), a refresh that returned `invalid_grant` is a reason to link the customer again, and so is a failed refresh that made you stop refreshing that customer. Before acting on either, rule out a suspension, and rule out a cause on your own side.

Once both are excluded, go ahead. Because this connection has a refresh token, relinking means unlinking and then getting a new approval. That halts billing through the connection until your new code exchange succeeds, so settle a time first with an Admin or Billing member of the customer's organization.